### Nested AND/OR filters without a recursive `$ref`

*My search tool's filter can contain more filters, defined recursively. I really need Claude's scripts to call it. What rewrites work?*

Programmatic tool calling on the Claude API (code execution tool `code_execution_20260120` or later) rejects custom tools whose `input_schema` has a reference cycle, so the cycle must go. Option one is unrolling: write out a fixed number of filter levels, then use the innermost level's `description` to explain any deeper nesting. Option two replaces the recursive property with a plain object and puts the expected shape into words:

```json
{
  "type": "object",
  "properties": {
    "filter": {
      "type": "object",
      "description": "Has op (AND or OR) and clauses, a list of conditions or further filters of this shape."
    }
  }
}
```

After either rewrite, the tool can list the code execution version in `allowed_callers`.